"How will we show later that the agent helped?" asks a customer support director whose team is about to be studied for an automation project. She also wants to know what the study sessions will look like.

Anthropic's forward deployed engineering (FDE) team addresses both points in its December 7, 2026 playbook, "How Anthropic's engineers turn ideas into AI agents." It suggests running discovery as a series of deep-dive sessions with business subject matter experts (SMEs) and engineers. In those sessions the team observes the workflow end to end, capturing each step along with the systems and tools used.

The FDE team also recommends recording baseline metrics: volume, cycle time, error rate, and whatever quality measure the team already uses. These figures become the value baseline for the use case.